Ranges like 09:00:00 to 09:59:59 fill the fetch code of a bike-rental app's reporting job. The developer ends each one a second early to avoid counting a Claude organization event twice, then worries about events that fall inside that last second.

Window polling on the Compliance API's Activity Feed removes the need for the trick. Use `created_at.gte` (greater than or equal) for the lower bound and `created_at.lt` (less than) for the upper bound, then reuse one window's `lt` value as the next window's `gte`. Consecutive windows tile with no gap and no overlap:

```text
created_at.gte=2026-04-20T09:00:00Z  created_at.lt=2026-04-20T10:00:00Z
created_at.gte=2026-04-20T10:00:00Z  created_at.lt=2026-04-20T11:00:00Z
```

An activity stamped exactly 10:00:00 belongs to the second window only.

Timing matters as well. Set `created_at.lt` at least 1 minute in the past so that every activity in the window is already queryable; the first request above should not run before 10:01. Security posture activities can take longer than that minute.